**If I set a budget on a Claude Managed Agents scheduled deployment, what does it apply to, and am I locked in once I clear it?**

A scheduled deployment can carry a budget, and that budget is copied onto each session the deployment fires. Every fired session thus starts with the spend ceiling already set.

You are not locked in at the deployment level. A deployment's budget has its own update semantics: it can be cleared and later re-added. An individual session's budget follows stricter rules. It can be set only at creation, adding one afterwards returns a 400, and removing it with `budget: null` is permanent. Code that manages both objects should keep the two rule sets apart.